**Q: On a Claude model with a 200K context window, what does the API do when my agent goes over? I figured it would quietly drop the oldest messages.**

It rejects the request instead. According to the Claude Cookbook's context engineering notebook (March 20, 2026), earlier Claude models cap at a 200K-token context window. Once context exceeds that limit, the API rejects the next request, and an agent with no context management stops mid-run and cannot continue past that point.

The notebook illustrated this by clipping its baseline research run at the turn where context first crossed 200,000 tokens. Viewed that way, the agent completed 3 turns before the rejection, with the task unfinished. Claude Sonnet 4.6 and Claude Opus 4.6 both provide a 1M-token window, under which that same run completed.